**In Go I can't find `traces.max_content_bytes` on the telemetry destination request. Is it Python-only? Also, what else can this API do after creation?**

Go has it under another spelling. When you create an OpenTelemetry destination for the Claude API, the field is `traces.max_content_bytes`; it appears as `Traces.MaxContentBytes` in the Go and C# SDKs and as `traces.maxContentBytes` in Java and PHP. Set it to a size in bytes that your observability platform accepts, in the same request as the endpoint URL and headers.

Creation is one method of the telemetry destinations API. The others list destinations, test them, change them, delete them, and add or remove a single workspace.